**Q: Our CI runners check the repo out to a different path every time. Can the TypeScript Agent SDK key stored sessions by something other than the directory?**

Yes, with Claude Agent SDK v0.3.234 or later. Normally a `SessionStore`, the adapter that mirrors transcripts to your backend, receives keys derived from the working directory. In TypeScript, set `CLAUDE_CODE_PROJECT_DIR_NAME` beside `CLAUDE_CONFIG_DIR` in the query's `env` option. The SDK then keys that query's entries, along with its `resume` and `continue` lookups, by the name you chose.

Standalone helpers need a second step. Functions such as `listSessions` and `deleteSession` accept no `env` and read the process environment instead. Set `CLAUDE_CONFIG_DIR` and the same `CLAUDE_CODE_PROJECT_DIR_NAME` value in the host process environment too.